**Q: It would save me a step if new hires landed in the right permission groups as soon as they join. Can an invite sent through the Claude API do that?**

Yes, if yours is a Claude Enterprise organization with RBAC (role-based access control) groups. The Create Invite endpoint, `POST /v1/organizations/invites`, takes an optional `rbac_group_ids` parameter, which is an array of up to 100 RBAC group ID strings. The groups are assigned to the user when the invite is accepted.

Two conditions apply to a non-empty array. The organization must be a Claude Enterprise organization with RBAC groups, and the key must carry the `write:rbac_groups` scope. A group with an attached role that grants owner access cannot be filled this way, and such a request returns 400 `rbac_group_grants_owner_access`.